`quality-supervisor` is included in the Quality Supervisor plugin on the Claude marketplace, where it is described as an "Autonomous QA quality supervisor for Qase." It routes quality questions to the right analysis, whether coverage gaps, failure triage, flakiness or release readiness, and produces evidence-backed reports. The plugin also includes a `PreToolUse` component, which runs before a tool call.